**Which npm package do I need for Claude on Amazon Bedrock in TypeScript?**

*I'm wiring a TypeScript service up to Bedrock's `bedrock-runtime` endpoint. I assumed I'd just grab the latest tag of Anthropic's Bedrock package. Fine?*

The package is `@anthropic-ai/bedrock-sdk`, and the install command for this endpoint specifies major version 0:

```bash
npm install @anthropic-ai/bedrock-sdk@0
```

The `@0` suffix keeps the Anthropic TypeScript SDK on the last major version before API version `2026-10-21`. Taking the latest release would send `2026-10-21` by default, including through Amazon Bedrock. That is a problem if you call Claude models numbered 4.6 or lower, which don't support this version on Bedrock and can answer with a 400 error.